How does a restaurant-chain inventory agent get permission to message kitchen managers on Slack? Its Go backend already has an empty vault (the Claude Managed Agents store for MCP server credentials) and a manager's OAuth tokens, but the two are not yet connected.

The missing step is `client.Beta.Vaults.Credentials.New`, a beta Go SDK call. The vault ID is passed positionally, and the `OfMCPOAuth` variant of `Auth` describes the login:

```go
credential, err := client.Beta.Vaults.Credentials.New(ctx, vault.ID, anthropic.BetaVaultCredentialNewParams{
    DisplayName: anthropic.String("Alice's Slack"),
    Auth: anthropic.BetaVaultCredentialNewParamsAuthUnion{
        OfMCPOAuth: &anthropic.BetaManagedAgentsMCPOAuthCreateParams{
            MCPServerURL: "https://mcp.slack.com/mcp",
            AccessToken:  "xoxp-...",
            ExpiresAt:    anthropic.Time(time.Date(2026, time.April, 15, 0, 0, 0, 0, time.UTC)),
            Refresh:      refresh, // anthropic.BetaManagedAgentsMCPOAuthRefreshParams
        },
    },
})
```

`MCPServerURL` names the server that the credential is for. `AccessToken` is a plain string, the expiry goes through `anthropic.Time`, and `Refresh` carries the token-renewal details. The credential's `DisplayName` is wrapped in `anthropic.String`.